**What AWS permissions does Claude Code need to call models on Bedrock?**

Create an IAM policy that allows four Amazon Bedrock actions on three kinds of resources: inference profiles, application inference profiles, and foundation models. The Bedrock statement of the policy for Claude Code looks like this:

```json
{
  "Sid": "AllowModelAndInferenceProfileAccess",
  "Effect": "Allow",
  "Action": [
    "bedrock:InvokeModel",
    "bedrock:InvokeModelWithResponseStream",
    "bedrock:ListInferenceProfiles",
    "bedrock:GetInferenceProfile"
  ],
  "Resource": [
    "arn:aws:bedrock:*:*:inference-profile/*",
    "arn:aws:bedrock:*:*:application-inference-profile/*",
    "arn:aws:bedrock:*:*:foundation-model/*"
  ]
}
```

If the wildcards are broader than you want, limit `Resource` to specific inference profile ARNs. The complete policy has a second statement covering AWS Marketplace subscriptions. These `bedrock:` actions don't cover Mantle, the Bedrock endpoint that serves Claude in the native Anthropic API shape, which has its own actions under the `bedrock-mantle:` prefix.